**What would change if the report writer switched models?**

Finance asks the team behind a penetration test report generator to trim spending. The tool runs on Claude Mythos 5 and uses about 10 million input tokens and 1 million output tokens a month. The engineers don't want to resize prompts or shorten reports.

Claude Fable 5.2 is worth evaluating. Like Claude Mythos 5, it has a 1M-token context window, 128K maximum output, always-on adaptive thinking (the model decides how much to think) and a default effort of `high`. Price and recency differ. Claude Mythos 5, which requires verification, costs $10 input and $50 output per million tokens and has a January 2026 knowledge cutoff. Claude Fable 5.2 costs $8 and $40 with a June 2026 cutoff. At base prices, the monthly bill would fall from $150 to $120.